Suppose a platform on Claude Platform no longer wants a customer covered by Enterprise Frontier Safeguards (EFS) and must decide whether the customer's user profile survives. If it should survive, the platform removes only the eligibility mark that the profile carries. If it shouldn't, deleting the profile clears the mark along with it. Neither choice replaces moving the customer's requests off EFS, which is required in both cases. Planning to serve the customer with zero data retention (ZDR) changes the answer: the eligibility mark must then stay.